`browser_toolset_20260801`, the browser toolset in the `tools` array of the Claude Messages API, includes seven members named `find`, `read_page`, `get_page_text`, `read_console`, `read_network`, `screenshot` and `zoom`. The toolset's optional `configs` object has a separate key for each of them, matching the member name exactly, for example `configs.read_console` or `configs.get_page_text`. Leaving a key out means that member's defaults apply.